Priyanka teaches a programming class on a shared lab computer and wants none of her credentials left for the next instructor. Before she leaves, she notices this line from Claude Code:

```
Your account or API key may still be in the config file. Run claude auth logout.
```

Claude Code classes this message as an authentication error. It is a warning that her account, or her API key, may remain stored in the config file. The wording says "may", so it does not confirm that a credential is there, but it does not rule that out either. The message also supplies its own remedy, so Priyanka has no need to guess at a command. She opens a terminal and runs exactly what Claude Code names:

```
claude auth logout
```